**Folder of documents in, one clean table out. How would you divide that among agents in Claude Managed Agents?**

Build a pipeline of specialists under one lead, in a Managed Agents (beta) multiagent session:

- An extractor, which should be fast (Claude Haiku 5.5, for example), writes one JSON file per input document.
- A verifier checks each JSON file against the document it came from.
- The lead applies the corrections and writes the final table to `/mnt/session/outputs/`.

This is the same shape as an engineering lead with a reviewer and a test writer: each specialist is its own agent, rostered by ID in the lead's `multiagent` config. The agents run in separate threads that share the container's filesystem but not their conversations, so every task the lead delegates has to state its input and output paths.